# Troubleshooting Reference: Setup Errors in the Long-Horizon Coding Agent Demo

LEARNINGS.md in the archived repository anthropics/riv2025-long-horizon-coding-agent-demo recorded these errors while the project was being deployed to a new AWS account. `<ACCOUNT_ID>` is the 12-digit AWS account number, `<REGION>` is the target region and `<ROLE_NAME>` is the AgentCore execution role.

| Symptom | Recorded cause | Fix |
|---|---|---|
| `ModuleNotFoundError: No module named 'bedrock_agentcore.cli'` | `pip install bedrock-agentcore` registered an `agentcore` entrypoint for a module that did not exist. | Use the AWS CLI for runtime management. |
| HTTP 401 from `npm install` | `resolved` URLs in `infrastructure/package-lock.json` pointed at an internal npm registry. | Run `rm infrastructure/package-lock.json`, then `cd infrastructure && npm install`. |
| VPC-not-found errors from CDK | The shell had exported `AWS_REGION` for a non-target region, and CDK tried to deploy there. | Run `make deploy-infra AWS_REGION=<REGION>`, or `unset AWS_REGION` first. |
| `SSM parameter /cdk-bootstrap/hnb659fds/version not found in <REGION>` | CDK had not been bootstrapped for the account and region. | Run `cdk bootstrap aws://<ACCOUNT_ID>/<REGION>` before the first deploy. |
| `ValidationException: Access denied while validating ECR URI` | The execution role lacked ECR read permissions when `create-agent-runtime` ran. | Add an inline policy to `<ROLE_NAME>` manually. |

Two rows need further notes. Passing `--registry https://registry.npmjs.org` does not cure the npm failure, because the `resolved` fields in the lock file take precedence. Only regenerating the file against the public registry was recorded as the fix.

The ECR error arose because the demo's CDK stack does not add ECR read permissions to the execution role automatically. The inline policy must allow three actions on resource `*`: `ecr:GetAuthorizationToken`, `ecr:BatchGetImage` and `ecr:GetDownloadUrlForLayer`.